**Why did Claude Code stop deleting old session files, and what's this `/status` warning?**

*I edited my settings last week and now `/status` has a warning about cleanup. Related?*

Very likely. Claude Code only deletes old data under `~/.claude` when it can safely work out the retention period. When it can't, it pauses its age-based cleanup, called the retention sweep, and the `retention_sweep` event reports the reason for the pause.

`/status` displays a warning in two situations: a settings file can't be read or parsed, or there are settings errors while `cleanupPeriodDays` or `desktopSessionCleanupPeriodDays` is set. That warning stays until you fix the underlying cause. Since you recently changed your settings, start by looking for the file that no longer parses or contains errors, and correct it.